**Q: Why pay for test calls to Claude at all? Comparing request N with request N+1 from our logs seems like enough to find preserved-thinking problems.**

The comparison is useful for finding candidates, but it can be wrong both ways. Preserved thinking (on Claude Fable 5.2 or Claude Haiku 5.5, for example) requires replayed thinking blocks to match the conversation that produced them, and only the API's response is ground truth for that match.

A client-side diff misses edits it cannot see: media bytes that changed behind a URL, or a part of the request your capture left out. It can also flag changes that the API tolerates, sending you after non-problems.

Confirm on a test slice with the `thinking-binding-controls-2026-08-01` beta header and `prefix_mismatch_behavior` set to `"drop_block"`, then read what the response reports.